A revenue leader who wants to locate a sales organization's current stage, and learn what moving up one level requires, can use a maturity model that Anthropic provides for this purpose. The model sits inside a guide to rolling out Claude across sales. Anthropic released that guide on September 15, 2026, under the title "Building an AI-native revenue organization."